**Q: Everything on AWS needs that long `global.anthropic...` model name for Claude Sonnet 4.6, correct? We're setting up Claude Platform on AWS.**

No, that prefix belongs to Amazon Bedrock only. Claude Platform on AWS takes the same short ID as the Claude API:

```
Claude Platform on AWS:            claude-sonnet-4-6
Amazon Bedrock (bedrock-runtime):  global.anthropic.claude-sonnet-4-6
```

Bedrock is the single exception among the platforms that host Claude Sonnet 4.6. There the model is served from the `bedrock-runtime` endpoint, you reach it through the InvokeModel and Converse APIs, and it carries a Bedrock-style ID. The Claude API, Microsoft Foundry, Claude Platform on AWS and both Google Cloud offerings (Google managed and Anthropic managed) all use plain `claude-sonnet-4-6`. For your setup, leave the `global.anthropic.` prefix off.